`known_constructions.md` is a reference file inside the math-olympiad skill, part of the math-olympiad plugin in the GitHub repository anthropics/claude-plugins-official. Its path is `plugins/math-olympiad/skills/math-olympiad/references/known_constructions.md`, and its title is "Construction Patterns". The file collects methodological patterns for finding optimal constructions. It covers three of them: spread vs cluster (when the symmetric choice is the worst one), the moment curve for distinctness (getting generic vectors from Vandermonde determinants), and recognizing √n structure when brute-force results point to √n-sized blocks.